`claude-opus-4-5-20251101` is the full dated ID of Claude Opus 4.5. The same model also answers to a shorter alias, `claude-opus-4-5`, and the alias is the form to use. This Python SDK call looks the model up through the Models API by its alias:

```python
m = client.models.retrieve("claude-opus-4-5")
```

Claude Opus 4.5 is deprecated and retires on Jan 22, 2027 on the Claude API and the platforms that share its schedule. Amazon Bedrock and Google-managed Google Cloud set their own dates.